**A colleague told me the tiered social studies worksheets from the k12-lesson-differentiation skill can run up to three pages each. Is that the limit?**

Three pages is the limit for a different document. For social studies lessons, the `k12-lesson-differentiation` skill in the anthropics/k12-teacher-skills repository caps each student worksheet at 2 pages. The 3-page maximum applies to the teacher document, which is the differentiation plan. The skill produces a worksheet for each of three tiers (below, at and above proficiency level, labeled Group A, Group B and Group C), and the 2-page cap applies to each worksheet separately.